Not sure which channels a daily summary should cover? Claude can propose them. In a Claude Tag direct message (DM), send: "@Claude search the workspace and tell me what you find about me, my work and my priorities, then propose the channels you should watch for me." You can also list the channels and key people yourself. If the DM first asks you to connect your Claude account, follow that prompt. A single message giving the timing, what to watch, and what to bring back then requests the morning brief, a scheduled routine.